**Getting both speed and reasoning from one matcher**

A Claude Code plugin that needs fast deterministic checks and complex reasoning on the same Bash calls can list two entries under one `PreToolUse` `"Bash"` matcher. A script handles the quick part, with a timeout of 5, and an LLM prompt handles the deeper part, with a timeout of 15:

```json
{"type": "command", "command": "bash ${CLAUDE_PLUGIN_ROOT}/scripts/quick-check.sh", "timeout": 5}
```

```json
{"type": "prompt", "prompt": "Deep analysis of bash command: $TOOL_INPUT", "timeout": 15}
```

Sharing a single `"hooks"` array, the command hook and the prompt hook form what the plugin-dev hook migration guide calls the hybrid approach to multi-stage validation.